`ai-readiness`, a private-equity skill in Anthropic's anthropics/financial-services repository, lists four revenue and front-office AI leverage points: RFP (request for proposal) and proposal first drafts, which it calls a big lever if revenue is project-based; sales call summaries and CRM hygiene; customer support ticket triage and first-response drafting; and quoting for configured or complex products. It also names three sector-dependent operations patterns: SOP (standard operating procedure) and quality documentation generation, scheduling and dispatch for field services and logistics, and code generation and review for software portfolio companies.